`/ip-legal:cease-desist` is a skill in the ip-legal plugin of Anthropic's claude-for-legal repository that drafts cease-and-desist letters but does not send them. Its send mode, despite the name, produces a draft calibrated to the user's enforcement posture:

```
/ip-legal:cease-desist --send
```

Among the things the skill says it does not do, the first is sending the letter: "Drafting only. The user sends, after approval."